First request latency is the added delay on the first Claude API call that uses a specific structured outputs schema. The API has to compile the JSON schema into a grammar, and the call takes longer while that compilation runs. The cost is tied to the particular schema, so an application that introduces a schema it has never sent before meets the delay again for that schema. This holds for Claude Mythos Preview and for all models versioned 5.5 or lower, such as Claude Opus 5.5.